**When Cancel a Message Batch can be used**

The beta Cancel a Message Batch endpoint of the Claude API, `POST /v1/messages/batches/{message_batch_id}/cancel`, may be called on a batch at any time before that batch's processing ends. The end of processing is the limit on timing. A Message Batch here means a batch of requests handled by the Message Batches API. Canceling in time doesn't guarantee that every request stops, because in-progress requests that are non-interruptible may still complete.